The author of a Claude Code plugin for her game studio wants something to keep watching in the background while her teammates work, and she does not want each of them to start it by hand.

Claude Code 2.1.105 added background monitor support for plugins. She declares it with the `monitors` key in the plugin's manifest, the file that describes the plugin. The key is top-level, so it belongs at the outermost level of the manifest and is not nested under another key.

A monitor declared this way auto-arms, meaning that it is switched on without a manual step. There are two moments when this can happen: at session start, or on skill invoke, when a skill is called. Her teammates get the monitor at one of those points without launching it themselves.